**Aren't context editing and compaction the same thing? Which one works with the memory tool?**

They are different features, and Claude's memory tool pairs with both for managing long-running conversations.

| Feature | What it does | Where |
| --- | --- | --- |
| Context editing | Clears specific tool results | On the client |
| Compaction | Automatically summarizes the whole conversation when it approaches the context window limit | On the server |

So context editing is selective, removing particular tool results, while compaction condenses older conversation context into a summary.

The memory tool covers a separate need. It lets Claude store information in files under `/memories` that persist between sessions, so Claude can read that information back on demand without holding all of it in the context window.